**Refusals that arrive with no model suggested**

Setting a workspace rate limit of 0 on a fallback model stops server-side fallback (Claude API, beta) from retrying a refused request on it, and the earlier model's refusal is what comes back. The outcome is the same when a compaction summary was declined, when a stream still has a tool-use block open, when the refusal belongs to an excluded category, or when default routing has no model for the category. No later `fallbacks` entry runs in any of these cases, and each one leaves `stop_details.recommended_model` set to `null`.